Legacy Zero Data Retention (ZDR) changes how you adopt Enterprise Frontier Safeguards (EFS, beta) on Claude Platform on AWS. For any existing workspace on **Legacy ZDR**, the Claude Console shows the **Enterprise Frontier Safeguards** card as **Ineligible**, so that workspace can't be moved over. The route is a new workspace, with the card selected during its creation. Leave your traffic running on the existing workspaces until you have finished checking the new setup.